**Monthly API credits on Claude Max, Ultra, and Team plans**

Monthly API credits are included with Claude Max, Ultra, and Team plans. Because they come with the plan and aren't purchased, they can't be refunded. They also have a fixed lifetime: monthly API credits expire at the end of each billing cycle. They are distinct from usage credits, which a subscriber buys and which need an active paid plan to be used.